**Which direction of a model switch preserves reasoning**

Earlier reasoning survives when a Messages API conversation is upgraded from `claude-fable-5-1` to `claude-fable-5-2`. On the way back, the reasoning written by the newer model is dropped without an error. The difference comes from which model can read whose thinking blocks: those from Claude Fable 5.1 are readable by Claude Fable 5.2, whereas those from Claude Fable 5.2 are unreadable by Claude Fable 5.1.